A pub-quiz host app on Claude Haiku 5.5 moves to a lightning round with new rules after an hour of play. The developer rewrites the standing instructions at the top of the request, and the first lightning question arrives after the entire game has been reprocessed.

Editing the top-level system prompt on the Claude API invalidates the system and messages caches. Leave it untouched and append the new rules to `messages`:

```json
{"role": "system", "content": "Lightning round: one-line questions, no hints."}
```

The instruction sits after the cached prefix, so the game so far is still read from the prompt cache. No beta header is needed. Mid-conversation system messages work on Claude Haiku 5.5, Sonnet 5.5 and 5.6, Opus 4.8, 5, 5.5 and 5.6, Fable 5, 5.1 and 5.2, and Mythos 5, 5.1 and 5.2.